**A nameless entry in the monthly totals**

Helen, a finance analyst at a consultancy with the Admin role, is reviewing last month's Claude Desktop token use. Some counts appear with no name and no email, and she suspects a reporting bug. She also wonders whether the totals dropped when a contractor left and was removed from the organization.

Neither is the case. When a user is removed from the organization, the **Desktop usage** page in the Enterprise Admin Console (**Organization settings > Desktop 3P > Desktop usage**) still includes that user's counts in the organization's totals. The page shows those counts without a name or email, so the contractor's activity is a likely explanation for the blank entry. Helen can treat it as usage that still belongs in the total, keeping in mind that all counts on the page are approximate.